If you export a new proxy address in your shell while a Claude Code session is open, that session keeps working with the values it started with. The reason is that Claude Code reads exported shell variables once, when it starts. The order that works is to set the values first and launch afterward. This holds for the environment variables through which Claude Code is set up for corporate networks: proxy servers, custom Certificate Authorities, and mutual TLS (client certificate) authentication.